**I keep switching to a separate terminal app to run my tests while Claude edits. Does the Claude Desktop Code tab have its own shell?**

It does. The integrated terminal runs commands next to your session, so there's no need to leave the app. Open it by selecting **Terminal**, or press ``Ctrl+` ``, which is the same shortcut on macOS and Windows. It starts in the session's working directory, so `npm test` or `git status` will see the very files Claude is editing. For a second tab, click **+** above the terminal and pick **Terminal** if a menu appears. The terminal is offered in local and SSH sessions, though some WSL sessions and some SSH sessions on a Windows remote machine may lack it.